Diego maintains a trip-planning bot for a cycling club, built on the Claude API. His weather function cannot run without a place, and so far he has only written "needs a city" in a code comment. He wants a structured way to tell Claude that the place is text and must be supplied.

That information goes in the `input_schema` part of the tool specification, which is the JSON schema describing the function's arguments. It is an object schema with three keys: `"type": "object"`, a `properties` map describing each argument, and a `required` list of argument names. For a `get_weather` tool, `location` is a string property whose name also appears in `required`:

```python
"input_schema": {
    "type": "object",
    "properties": {
        "location": {
            "type": "string",
            "description": "The city or town to get the weather for."
        }
    },
    "required": ["location"]
}
```

This block sits beside the tool's `name` and `description`.